**A Claude Code status line cache that never gets reused**

If a Claude Code status line script writes its git results to a temp file but gains nothing from doing so, check how the file is named. A cache works only when the name stays stable from one invocation to the next within a session. An identifier tied to the process has a new value on each status line invocation, which breaks that stability. The identifiers to avoid are `process.pid` in Node.js scripts, `os.getpid()` in Python scripts and `$$` in Bash scripts.